**Q: Our integration with the Claude API's External Storage beta needs to tell errors apart in code. Is there a machine-readable label to look at?**

There is. The beta defines error details objects, and each one is identified by an `error_code`. The codes include:

- `external_storage_in_use`
- `external_storage_in_workspace_policy`
- `external_storage_not_available`
- `grant_required`
- `invalid_storage_arn`
- `provider_not_allowed`
- `storage_already_registered`
- `storage_attach_limit_reached`
- `storage_capacity_reached`

Each code has its own object. For example, `BetaGrantRequiredErrorDetails` carries `error_code: "grant_required"`, and `BetaInvalidStorageARNErrorDetails` carries `error_code: "invalid_storage_arn"`. Two of the codes concern deletes and come with HTTP status 400: `external_storage_in_use` means that the storage is `active` or `draining`, and `external_storage_in_workspace_policy` means that an Enterprise Frontier Safeguards workspace policy lists it as allowed storage.